**When a Code session can't fetch pages on a network that blocks `api.anthropic.com`**

A Claude for Government member whose network blocks `api.anthropic.com` could see web fetch fail in the Code sessions of Claude Desktop, because each session contacted that host before it fetched a page. That step was removed. Two conditions apply before a member gets the corrected behavior: the app must be version 1.37937.0 or newer, and a restart must have happened. The fix shipped in Claude for Government release 2026.09.08.1.